To send a first Zoom chat message as a user account rather than as a bot, a developer begins by reading the API Selection Guide and completing Environment Setup. After that come obtaining the Client ID and Client Secret, adding the required scopes and implementing the OAuth flow, with the first message sent as the final step. Those six steps make up the getting-started checklist for the Zoom Team Chat API in the `build-zoom-team-chat-app` skill, part of the partner-built Zoom plugin for Claude.